Custom Skills in Claude Code live on the filesystem. Each is a directory that contains a `SKILL.md` file, and nothing has to be uploaded through an API. Personal Skills go in `~/.claude/skills/`, while project Skills go in `.claude/skills/`. For a Skill named `nda-review`, the two possible paths look like this:

```
~/.claude/skills/nda-review/SKILL.md
.claude/skills/nda-review/SKILL.md
```

Claude discovers Skills in these locations and uses them automatically.